Linked billing, workload authorization grants and signing in with Claude are beta features that Claude Platform on AWS doesn't currently provide. For the last of the three there is a stated alternative: an app that supports signing in with Claude is created in an organization on the first-party Claude API instead of one on Claude Platform on AWS. The three stand as exceptions on a platform where most new features and beta headers become available without a separate integration step.